**Exercise with solution: should this grant get a token?**

An authorization server accepts workload authorization grants (beta, by request), the short-lived JWTs that Anthropic signs for agents in Claude Managed Agents. A request arrives at Unix time 1796745620 with no `scope` parameter. Part of the decoded grant:

```json
{ "alg": "ES256", "typ": "oauth-wag+jwt", "kid": "key-..." }
```

```json
{
  "iat": 1796745600,
  "nbf": 1796745585,
  "exp": 1796745645,
  "jti": "K7QZ3M2XVBN4WJ5RT6YHCD2PLE"
}
```

The server's records show that it accepted a grant with this same `jti` ten seconds earlier. Decide the outcome.

**Solution.**

*Signature.* Look up the issuer's key that `kid` identifies and verify with it. The header's `alg` has to equal that key's `alg`, currently `ES256`, so this value is plausible. Had the header said `none` or named an HMAC algorithm, the grant would be refused outright.

*Time.* 1796745620 lies between `nbf` and `exp`, so the check passes. A server that also looks at `iat`, the signing time, should tolerate a few seconds of clock skew.

*Scope.* The missing parameter is not an error. The server falls back to its default scope and confirms that the caller is allowed it.

*Replay.* The `jti` was accepted before, so no token is issued. The server returns a standard OAuth error such as `invalid_grant`.

With a fresh `jti`, the excerpt still would not settle the question. A token requires all ten checks: issuer, signature, type, audience, time, `resource`, `aud_tenant` if the server uses it, caller policy, scope and replay. The values for several of those are not shown above.